Claude started behaving differently in an engineering team's Slack channel overnight, and Marcus suspects that one of the people he delegated setup to changed something. He opens the **Activity** page at `claude.ai/admin-settings/claude-tag/audit` and finds nothing about it.

That page is the wrong place to look. In Claude Tag, the **Activity** page covers scheduled work, memory, and network events, and it doesn't list what channel managers do. Channel managers are the people allowed to configure assigned channels, and their activity goes to the organization's audit log, which Marcus reads through the Compliance API.

The audit log holds three kinds of channel manager events: role channel assignments (a channel assigned to or removed from a manager role), credential changes, and settings saved from a channel's Configure page. It never includes secrets, and for Configure page changes it shows which fields changed, not the values entered.